The developers at a state revenue department work in a terminal. Their analysts already query an internal code search service from Claude Desktop, signing in through an app that tenant administrator Mei registered, and the developers want the same access.

Claude for Government can deliver an **OAuth (pre-registered app)** connector, a link to the service's MCP server, to the Claude Code command-line tool. Mei takes two steps. In the connector wizard she sets **Callback port** to the port registered for Claude Desktop. She then adds a second redirect URI to the app's registration with the sign-in provider, replacing `PORT` with that same port:

```
http://localhost:PORT/callback
```

With Claude Desktop registered on port 53280, this becomes `http://localhost:53280/callback`. One exception could stop her plan: a connector that has a tenant ID is not delivered to the command-line tool.